**Q: Zoom plugin for Claude, Scribe transcription use case: which skills does it pull in?**

Three, and only one of them is primary. In the partner-built Zoom plugin (anthropics/knowledge-work-plugins on GitHub), the Scribe Transcription Pipeline use case chains these skills:

- `scribe` is the primary skill, for transcribing files with Zoom AI Services Scribe.
- `rest-api` is optional and serves as a storage or download source.
- `webhooks` is optional and covers webhook hardening.

The two optional skills match parts of the pipeline you may or may not have. The `rest-api` skill is relevant when you fetch Zoom recording files to re-transcribe, and `webhooks` is relevant when you monitor batch jobs through webhook notifications.